Structured Outputs is the Claude API feature for enforcing a schema on what the model returns. A developer uses it through `output_config.format`. Behind that schema enforcement is a grammar: the feature involves grammar compilation and grammar caching, and both are part of understanding how Structured Outputs behaves once `output_config.format` is in use.